**Q: Beyond generating app components, what does the CrowdStrike Falcon Foundry plugin for Claude offer on security, debugging and calling Falcon APIs?**

The plugin treats these as cross-cutting concerns, meaning topics that apply across an app rather than to one component. Its security patterns cover OAuth scope hardening and input validation. For debugging, it provides systematic troubleshooting of deploy errors and manifest errors. When a serverless function needs to call Falcon platform APIs, the CrowdStrike Falcon Foundry plugin supplies the correct patterns for doing so with two of CrowdStrike's SDKs (software development kits), gofalcon and FalconPy.